**A weather lookup and a desktop spreadsheet**

Two requests land on a developer's desk. The first asks for Claude to fetch forecasts from a weather service's API. The second asks for Claude to operate a spreadsheet program in a desktop environment. Both involve action outside the conversation, and the Claude Messages API has a feature for each. Giving Claude tools to call external services and APIs is known as tool use, which fits the forecasts. Controlling a desktop computer environment is the role of the computer use tool, which fits the spreadsheet.